**Q: Can I rely on the cases and registration details in an ip-legal clearance memo as written? Where do mistakes usually creep in?**

Check them first. The memo from `/ip-legal:clearance`, the trademark triage skill in Anthropic's claude-for-legal repository, ends with a Citation verification notice. It says every case, registration number, statute and database result in the memo must be verified against the authoritative source before anyone relies on it. The notice names three items as the most common sites of error: registration numbers, class designations and first-use dates. Its last instruction is "Do not cite a result you cannot open." A registration listed in the memo's similar-marks table should therefore be opened and confirmed before you cite it.